Marisol runs IT for a furniture retailer that just signed up for Claude Enterprise. She has a spreadsheet of 4,000 employees and has started ticking boxes next to each name to decide who gets which features. After two hundred rows she knows this won't scale.

Claude Enterprise handles this with groups. A group is a named set of members, and it lets an administrator configure capabilities for many members at once instead of one at a time. Marisol doesn't have to build the lists herself, because her company's identity provider (IdP) already sorts employees into groups, and Claude reads them automatically from the SCIM sync. An organization that doesn't sync creates its groups by hand in Organization settings instead. Either way, Marisol can drop the spreadsheet and decide access for each group, such as store managers or buyers.